**Is Anthropic's On-Call Kit only for CI teams? We run on-call for something else entirely.**

No. The On-Call Kit, published in the GitHub repository anthropics/oncall-kit, puts Claude in a team's incident channel to investigate alerts and post a first-pass diagnosis for a human to act on. It is written for a CI/build-infrastructure on-call because that is its worked example, but its README says "nothing binds it there." A team with a different kind of on-call can adapt it. The README uses a payments on-call as its illustration, and the repository ships a complete fictional non-CI run in `examples/run1-webshop/`.